Azure infrastructure defined in ARM (Azure Resource Manager) templates, in Bicep templates or in code can be converted or migrated to Pulumi with a skill from the Pulumi plugin in the Claude plugin marketplace. Importing existing Azure resources is part of what that skill covers. It is listed in the plugin as `pulumi-arm-to-pulumi`.